`output_format=Order` on `client.beta.messages.parse()` passes a Pydantic class straight to the `anthropic` Python SDK 1.x as the description of the structured output. Where such a model already defines the output, this is usually the better option. The alternative is to call `client.beta.messages.create()` and assemble the schema dict manually inside `output_config`.

```python
# Usually better
client.beta.messages.parse(..., output_format=Order)

# Hand-built alternative
client.beta.messages.create(..., output_config={"format": {"type": "json_schema", "schema": Order.model_json_schema()}})
```